**Q: I believe a Jira comment posted through the API can have its visibility set to a role. Correct? I also need the calls for reading comments back.**

Correct. In the Jira Cloud REST API, `POST /rest/api/3/issue/{keyOrId}/comment` adds a comment, and the jira-api skill in Anthropic's claude-tag-plugins repository shows a `visibility` object beside the body. `<ADF>` stands for Atlassian Document Format, Jira's JSON tree for rich text.

```
{"body":<ADF>, "visibility":{"type":"role","value":"Developers"}}
```

A `GET` on the same path lists comments. The result is paged and sits under `.comments`, with the params `orderBy` (`created` or `-created`) and `expand=renderedBody`. For a single comment, use `GET/PUT/DELETE /rest/api/3/issue/{keyOrId}/comment/{id}`. To fetch several by ID, send `{"ids":[...]}` to `POST /rest/api/3/comment/list`.